**Q: Is there a built-in diagnostic for Claude Code self-hosted runners? Our hosts authenticate with an API key, if that matters.**

There is, and the authentication method matters. For self-hosted environments (public beta on Team and Enterprise plans), run this on the runner host:

```bash
claude auth login
claude self-hosted-runner doctor
```

The doctor subcommand opens an interactive Claude Code session with the runner's logs and state attached. Signing in first with `claude auth login` lets that session query your environment, its runners and its queued sessions. Without the sign-in, as on a host that authenticates with an API key, the doctor is limited to the local health endpoint, metrics and the runner's log. It reads that log only if the runner was started with `--log-file`.